A veterinary clinic owner, Tom, has scattered notes about an open receptionist position and no idea what should come first. The job-post-builder skill in Anthropic's Small Business plugin settles the order through its Job Post Structure Guide, a reference file that Claude is told to use for every job post. The guide recommends seven sections in this sequence:

1. Opening Hook
2. About the Company
3. About the Role
4. What You'll Do
5. What We're Looking For
6. Compensation + Benefits
7. How to Apply

The sixth section is conditional: it appears only if compensation is provided. If Tom gives no pay information, his posting leaves it out and has six sections. The order has a logic to it. About the Role, for instance, comes before What You'll Do because describing success in the role grounds the responsibilities that follow.